`build-zoom-team-chat-app` is a reference skill in the Zoom plugin for Claude, a partner-built plugin kept in Anthropic's knowledge-work-plugins GitHub repository. It is invoked as `/build-zoom-team-chat-app` and supplies background reference for Zoom Team Chat integrations. The skill is meant for use after the workflow is clear, once a request has been routed to a chat workflow. Its description covers user-scoped messaging integrations, chatbot experiences, rich cards, buttons, slash commands and chat webhooks.